**Code review, request logs, API responses: which should I believe most when Claude drops reasoning mid-conversation?**

Believe the API's own diagnosis first. On models with preserved thinking, such as Claude Fable 5.2, each `thinking` block's `signature` records the `system` prompt, the `tools` and the earlier messages. Editing any of those between requests invalidates the thinking blocks that come after the edit.

Three sources expose such edits, ranked by strength of evidence:

1. The diagnosis the API returns when you replay a conversation.
2. A diff of consecutive request bodies.
3. The harness code that builds those requests.

That ranking measures evidence and does not set the order of work. You still do the diff and the code read first, before paying for replays.